Subscribe an account to a plan, Update a base plan and Cancel a base plan are Zoom Billing's base-plan endpoints. In the Zoom plugin's granular scopes reference, part of Anthropic's knowledge-work-plugins repository, each has exactly one OAuth scope, and it ends in `:master`:

```
Subscribe an account to a plan   billing:write:subscribe_plan:master
Update a base plan               billing:update:plan:master
Cancel a base plan               billing:update:cancel_plan:master
```

None of the three is given an `:admin` alternative.